The `start` skill of the Zoom plugin for Claude (in anthropics/knowledge-work-plugins, under `partner-built/zoom-plugin`) names three situations in which it applies: choosing the right Zoom surface, shaping the architecture, and routing into the correct implementation skill. An implementation skill is one of the plugin's other skills that handles a specific job, such as `build-zoom-bot`. The stated point of `start` is to handle these situations without reading the whole Zoom doc set first.